Among its call-to-action principles, the content-creation skill of Anthropic's marketing plugin addresses urgency and risk. It advises creating urgency when the urgency is genuine, and offers "Join 500 teams already using this" and "Limited spots available" as sample wording. To reduce the risk a reader perceives, it suggests phrases such as "No credit card required", "Cancel anytime" and "Free for 14 days".